**Later backups stay idle behind a blocked model**

Consider a Claude API request whose `fallbacks` list has two models, where the workspace's limit for the first one is zero. The requested model refuses. The API doesn't skip ahead to the second entry; it returns the requested model's refusal, and `stop_details.recommended_model` comes back as `null`. In server-side fallback (beta), this outcome is what a workspace rate limit of 0 on a fallback model produces, so a blocked entry also keeps the entries behind it from running.